# Code review: a progress panel for a TypeScript Agent SDK app

The submitted handler tracks background tasks and thinking tokens:

```typescript
if (message.type === "system" && message.subtype === "task_updated") {
  tasks.set(message.task_id, message.patch);
  const endedAt = new Date(message.patch.end_time * 1000);
}
if (message.type === "system" && message.subtype === "thinking_tokens") {
  finalThinkingTokens += message.estimated_tokens;
}
```

**The patch overwrites the record.** `task_updated` (`SDKTaskUpdatedMessage`) signals that a background task's state changed, such as `running` becoming `completed`. Every field in `patch` is optional: `status`, `description`, `end_time`, `total_paused_ms`, `error` and `is_backgrounded`. A patch containing only `status` would erase the stored description. Merge it into the map entry for that `task_id`.

**The timestamp is scaled wrongly.** `end_time` is already a Unix epoch value in milliseconds, on the same scale as `Date.now()`, and it can be absent.

**A running total is being summed.** `thinking_tokens` (`SDKThinkingTokensMessage`, Claude Code v2.1.153 or later) is emitted while Claude produces a thinking block, redacted blocks included. `estimated_tokens` is the estimate so far for the current block, so adding it up overcounts. The per-frame increment is `estimated_tokens_delta`.

**An estimate is labeled final.** Both fields are meant for progress display. The final figure for the top-level agent loop is `usage.output_tokens_details.thinking_tokens` on the result message. It is available when the model or provider reports a breakdown, and it leaves out subagent tokens.

Revised:

```typescript
if (message.type === "system" && message.subtype === "task_updated") {
  tasks.set(message.task_id, { ...tasks.get(message.task_id), ...message.patch });
  const { end_time } = message.patch;
  const endedAt = end_time === undefined ? undefined : new Date(end_time);
}
if (message.type === "system" && message.subtype === "thinking_tokens") {
  currentBlockEstimate = message.estimated_tokens;
}
```